**Spatial deconvolution in Claude's scVI-Tools skill: DestVI only?**

DestVI is one of four. The scVI-Tools skill bundle, which is a single Claude skill for deep learning-based single-cell analysis with scvi-tools and the scVerse ecosystem, covers spatial transcriptomics deconvolution with DestVI, Tangram, cell2location and Stereoscope. If your lab already works with Tangram or cell2location, those are in scope alongside DestVI, and so is Stereoscope. Researchers working with spatial transcriptomics are among the people the skill is meant for, particularly when they need guidance on model selection, parameter tuning and best practices.